# Time-to-live hints in the Model Context Protocol (SEP-2549)

SEP-2549, "TTL for List Results," is a Model Context Protocol (MCP) proposal created on 2026-04-09 that has reached Final status. It is kept as a record of the design as accepted, so later protocol changes appear in the current MCP specification rather than in the proposal. The proposal adds two caching fields to certain results: `ttlMs` and `cacheScope`.

**Where the TTL is required.** A time-to-live (TTL) says how long a response may be treated as fresh. Servers MUST include `ttlMs`, a number of milliseconds, on the results of five methods:

- `tools/list`
- `prompts/list`
- `resources/list`
- `resources/read`
- `resources/templates/list`

**Which values are legal.** The value MUST be zero or greater. Zero means the response SHOULD be considered stale at once, and the client MAY fetch it again every time it needs the result. Should a server send a negative number anyway, clients SHOULD ignore it and behave as though the value were 0.

**What the number promises.** It promises less than it may seem to. The TTL is an estimate of freshness and not a guarantee, so a server MAY alter the underlying list while the TTL is still running. A server that does this and has advertised the `listChanged` capability SHOULD send the corresponding notification, such as `notifications/tools/list_changed` for tools.

**The companion field.** While `ttlMs` answers "for how long," `cacheScope` answers "by whom." It takes the value `"public"` or `"private"` and controls who may cache the response. The pair deliberately mirrors HTTP's `Cache-Control: public` and `Cache-Control: private`, carrying those familiar semantics into the MCP protocol layer itself.